Some changes can repeat an irreversible action while an outage is under way, and reviewing such changes before launch is the stated use of a skill offered through the Claude marketplace. The skill is named `what-if-the-stress-tester-built-this`. It is the single item included in the plugin "What If the Stress-Tester Built This," which Lex from SigmaStudioz made.